The same tokens can be sent again and cost far less the second time on the Claude API. An agent loop keeps transmitting its entire conversation with each turn, yet any part that has been cached is billed at the model's cache-read rate in place of the base input price. This behavior is prompt caching. A developer reviewing such a loop should expect full-length requests on every turn, with the saving visible in what the cached portion is charged.